The managing partner of an architecture firm has a new executive secretary. Ivan, who automates the firm's accounts, has to attach her to the partner's Zoom account and remove the previous secretary.

The Zoom Users API, as inventoried in the Zoom plugin in Anthropic's knowledge-work-plugins repository, has two related resources with different abilities. A user's assistants can be listed with GET, added with POST and deleted with DELETE at `/users/{userId}/assistants`, and a single assistant is deleted at `/users/{userId}/assistants/{assistantId}`. Schedulers can only be listed with GET and deleted with DELETE at `/users/{userId}/schedulers`, or deleted singly at `/users/{userId}/schedulers/{schedulerId}`. No POST is listed for schedulers, so the add operation exists only for assistants. Ivan's two calls would be:

```
POST   /users/{userId}/assistants
DELETE /users/{userId}/assistants/{assistantId}
```